**A header sent only when continuing**

A developer of a gardening-advice chat keeps conversations server-side and wants long planting calendars to continue after a pause. His draft adds the extra beta header only on the request that continues, and it assumes every early stop comes with something to continue from.

Both assumptions need fixing. Combining Resumable Messages with message threads on the Claude API takes two beta headers, sent on every request of the thread:

- `message-threads-2026-08-12`
- `resumption-2026-10-08`

The simplest arrangement attaches both wherever the thread's requests are built, from the first one onward.

A response on a thread might also not get a resumption token. The code should check that `stop_details.resumption` actually supplies a token before sending a continue request, and take the no-token handling for Resumable Messages when it doesn't.